**Taking a conversation back to an earlier point (Claude Agent SDK, TypeScript)**

A host sometimes needs to return a conversation to a point that it has already passed. Release 0.3.186 of the Claude Agent SDK for TypeScript introduced a control request for that purpose, including support for a durable resume anchor. The name of that control request is `rewind_conversation`, and rewinding the conversation is its job.